An alert wakes Daniel, the on-call engineer at a ticketing company: the job that syncs the skill list from the Claude API has failed. The log says only "400", because the job records the status and discards the body.

For the List Skills endpoint, `GET /v1/skills`, the status alone cannot identify the problem, since two specific error codes share it:

- `claude_code_key_creator_not_member` (HTTP status 400)
- `organization_on_hold` (HTTP status 400)

The code is the value of `error.details.error_code` in the response body. Daniel should change the job to parse the body and log that field, which tells the two cases apart.

His handler also needs a fallback branch. Besides these two codes, List Skills can return the general HTTP errors that any method of the Claude API can return.